Staff at an animation studio drop scripts, storyboards and spreadsheets into claude.ai all day. The studio's IT engineer already runs a server that judges AI traffic, and she wants it to give a yes or no on an upload before the file is kept, instead of finding it afterward.

File checks for Inference hooks fit this goal. As of December 4, 2026, they were in beta for Claude Enterprise organizations. With file checks, the organization's own AI security server can allow or deny files that members upload on claude.ai, and the decision happens before the files are stored.

Two limits shape her design. The checks cover some uploaded files, so she should not assume that her server sees every one. The beta was also offered to Claude Enterprise organizations, so the studio needs to be one.